Organizing, finding, and sharing brand content is the job that thousands of organizations give to one company's digital asset management software. That company is Canto, which dates to 1990 and employs about 260 people. Its financial backer is JMI Equity. These figures come from Anthropic's customer story on how Canto has reorganized its operations around agents running on Claude.